Which of several GUIDs belongs in the audience box? A developer connecting a library's book-recommendation kiosk on Azure Kubernetes Service to the Claude API has a tenant ID, an object ID and two client IDs in his notes.

He is filling in a federation rule for Workload Identity Federation, which matches the claims of a Microsoft Entra token before Anthropic exchanges it for an access token. For v2.0 Entra tokens, `match.audience` takes the client ID of the app registration that represents the Claude API audience in the tenant, the GUID written as `<APP_ID>`:

```json
"match": { "audience": "<APP_ID>" }
```

There is no need to guess. He can fetch an Entra token from inside the pod, decode it, and copy its `aud` claim exactly. The rule's `audience` must equal `aud`, and a mismatch is a common cause of a `401` `authentication_error`.